**From a workspace ID to an IAM resource on Claude Platform on AWS**

If your application already sends `wrkspc_01AbCdEf23GhIj` in the `anthropic-workspace-id` header, you have the ID needed to control who can use that workspace. Claude Platform on AWS treats workspaces as its primary IAM resource, and an AWS IAM policy allows or denies them individually. Combine the region, the AWS account ID, and the same `wrkspc_` ID. For region `us-west-2` and account `123456789012`:

```text
arn:aws:aws-external-anthropic:us-west-2:123456789012:workspace/wrkspc_01AbCdEf23GhIj
```

That string is the workspace ARN (Amazon Resource Name), whose general pattern is:

```text
arn:aws:aws-external-anthropic:{region}:{account-id}:workspace/{workspace-id}
```